**Speculative previews in the road trip planner**

The road trip planner quickstart (anthropics/claude-quickstarts) treats stream previews, the early partial events on a Managed Agent session stream, as speculative. Its accumulator keeps a snapshot that retires once the buffered `agent.message` with the same id lands in the event log. An orphan `event_delta`, which results from attaching mid-generation, is dropped. When `span.model_request_end` arrives with an error, the open snapshot is discarded.